**Q: I've shipped internal tools for years, so I'm skeptical. Did Jamf really build its self-evaluation tool in Claude Cowork in less than an hour?**

That is what Nick Benyo, a software engineer at Jamf, told Anthropic: the skill took under 45 minutes to build. It guides engineers through their performance self-evaluations, and Benyo described it as "a conversational UI with branching logic, role-based filtering, Jira integration, progress tracking, and structured file export." For comparison, he said something comparable at a previous employer was a full team and three months of build time. Both figures are Benyo's own account, given in Anthropic's customer Q&A with Jamf.